**I switch between permission modes in Claude Code a lot. I assume the setting that blocks edits outside the working directories only works in some of them, so I'd have to watch which one I'm in. Is that right?**

No. The setting you mean is `permissions.blockWritesOutsideWorkingDirectories`, and it applies in every permission mode. Whichever mode Claude Code is running in, the Write, Edit, and NotebookEdit tools refuse paths outside your working directories when the setting is on, so changing modes does not lift the restriction.

What limits the setting is the kind of tool, not the mode. It covers Write, Edit, and NotebookEdit, and it leaves out shell commands, MCP tools, and hooks.